`max_tokens` is both a Claude API request parameter and a `stop_reason` value. As a stop reason, it means the response hit the limit set in the request and was cut off. The remedies are to raise `max_tokens` or to use streaming. Two other values describe different endings: `end_turn` means Claude finished naturally, and `stop_sequence` means a custom stop sequence was hit.

```python
if response.stop_reason == "max_tokens":
    print("Truncated: increase max_tokens or use streaming")
```

This Python check separates truncated replies from the other two endings.